# Troubleshooting: the agent asks you to repeat the question

**Applies to:** agentic search loops on the Claude Messages API that use server-side compaction (beta `compact-2026-01-12`, edit type `compact_20260112`), such as the Claude Cookbook's Python harness for `claude-sonnet-5-5`. Compaction replaces a long conversation history with a summary when an input-token trigger is reached.

**Symptom.** A long benchmark question ends with the agent asking the user to restate what was asked. That response scores zero.

**Cause.** The compaction edit has no custom `instructions`. Compaction's default summarization prompt is built to be independent of the task, so nothing tells it that the question and the answer format must be kept. Afterwards the agent holds a summary of what it found and no record of what it was asked, and on long questions it frequently asks for a restatement.

**Fix.** Add an `instructions` string to the `compact_20260112` edit. The cookbook's version makes four demands of the summary:

1. Start with the user's original question, verbatim and complete, between `<original_question>` and `</original_question>`.
2. Report research progress: key sources found, data extracted, partial answers, and what is left to do.
3. Call no tools.
4. Include this exact sentence: "Provide your final answer wrapped in <result> and </result> tags."

**How much improvement to expect.** The gain depends on how frequently compaction fires. Low triggers show the largest effect, because one question may be compacted several times. At the 200K input-token trigger that the cookbook harness uses, the effect is smaller. The instructions are still the cheapest insurance in the harness at either setting, so keep them when the trigger is high.